The US endpoint type of Claude in Amazon Bedrock, an inference profile that routes across multiple regions within that geography, is offered for the Messages API in five regions of the Americas. Those are `us-east-1` (N. Virginia), `us-east-2` (Ohio), `us-west-1` (N. California), `us-west-2` (Oregon), and `ca-central-1` (Canada Central), and each also offers Global. Two further regions, `ca-west-1` (Calgary) and `sa-east-1` (São Paulo), have Global and nothing else.